**EFS for your own staff on AWS or Google Cloud**

*We used the Verification Portal to accept the terms for offering Enterprise Frontier Safeguards to customers on Claude Platform on AWS. Now our engineers want EFS for their own work. Back to the portal for that?*

No, this request goes to your Anthropic account team. On Claude Platform on AWS, using Enterprise Frontier Safeguards (EFS) for your own team's work in an internal organization is arranged by contacting the team, in place of the Verification Portal. Claude Models on Google Cloud (Anthropic managed) handles it the same way. So the two uses begin differently on these platforms: offering EFS to customers starts with an admin accepting terms through the portal, and internal use starts with the account team.